**Q: Our billing tool already reads Claude Console usage. Now the Enterprise side of the house wants costs billed back per claude.ai project. Is that possible, and is it a rewrite?**

It's possible, and your existing integration carries over. In a Claude Enterprise organization, the Usage and Cost Analytics API (beta) breaks down both cost and token usage by claude.ai project and by project tag, which is the basis for chargeback. That project-level breakdown is a Claude Enterprise use of the API.

Claude Console and Claude Enterprise organizations are served by the same endpoints, the same parameters and the same response fields, so one integration handles both. Expect two differences. The credential changes, since Enterprise sends a `read:analytics` key and Console sends an Admin API credential. Some dimensions also apply to only one organization type: `api_key_id`, for instance, is Console-only.